**Anthropic's Trust Center and Commercial Terms**

The Trust Center and the Commercial Terms are the two Anthropic resources to consult about its commercial offerings, a group that includes Claude for Work, the Anthropic API and Claude Gov. They give more information regarding the use of a commercial offering, and they are also where Anthropic directs people who want to know how to contact the company about a privacy-related topic.